**Auto-reversing accruals, approval authority and unusual amounts**

Accruals should auto-reverse, so Anthropic's finance plugin has the reversal flag verified before an entry is finalized. Four related checks accompany it: the treatment matches the prior period's, documentation is attached or referenced, the user has approval authority covering the entry, and no amount is unusual or out of pattern in a way that calls for investigation. All five appear in the review checklist of the plugin's `journal-entry` skill.